**Q: My slash command is supposed to pull in a file's contents, but Claude Code doesn't seem to load it. How do I track that down?**

File references in a Claude Code slash command use the `@` syntax, and the plugin-dev command-development testing guide in anthropics/claude-plugins-official gives three checks for when they are not working. Look at the `@` syntax in the command file, verify that the referenced file exists, and check that file's permissions.

```bash
# Check @ syntax
grep '@' .claude/commands/my-command.md

# Verify file exists
ls -la /path/to/referenced/file

# Check permissions
chmod 644 /path/to/referenced/file
```

The `grep` targets the command file, while `ls -la` and `chmod 644` target the file being referenced.